**Troubleshooting: tools are consuming a Claude API agent's context window**

*Symptom:* context grows quickly, and most of the growth comes from tool use. The fix depends on which tool content takes the space.

**Large results that can be fetched again.** File reads are a typical case. Try tool-result clearing first. This Claude API feature removes old tool results from context and keeps the record of each call. Afterward, check whether the agent is re-reading content that was just cleared. If it is, tune the clearing settings `keep` and `trigger`.

**Results that are hard to fetch again.** Output from an ephemeral API or from an upload may not be available a second time. Clearing is lossless only as long as the tool can be called again, so prefer compaction, which distills the context window into a summary. Then inspect the summary's fidelity on those particular results, since compaction is lossy.

**Large results that should never enter the window.** Programmatic tool calling (PTC) runs tools inside a program that the model writes, which keeps large results out of context altogether. The timing is what separates it from clearing: clearing removes results after they have already entered context, while PTC prevents them from arriving.

**Too many tool definitions.** An agent with many tools spends context on the definitions themselves, apart from any results. Tool search trims this tool-definition bloat.

*Quick check:* identify whether the tokens come from results or from definitions, then ask whether each result could be retrieved again. Those two answers narrow the choice among clearing, compaction, PTC and tool search.